SEO Toolkit & AI Visibility - Automations.app is a plugin listed in the Claude marketplace on claude.com. According to its listing, it provides 120 skills described as SEO, AEO and GEO skills. The listing names four areas that these skills cover: search measurement, technical SEO, content and AI visibility. Examples of the included skills are agency-data-scope-register, ai-crawler-policy-matrix and ai-entity-fact-reconciliation, each of which comes with a stated purpose and a list of inputs.